**Memo to the finance team: how we pay for the Claude API**

*What the invoice reflects.* Claude API billing follows our actual usage each month. Every payment is made in US dollars, and both credit card and invoicing options exist. You can follow usage during the month in the Claude Console.

*What we pay per token.* Accounts on the standard usage tiers are charged the published model prices. The tiers differ in rate limits, meaning how many requests we can make. Start has entry-level limits, Build raises them for growing applications, and Scale offers the highest standard limits for production workloads. Going beyond Scale is not a further standard tier; it takes a conversation with Anthropic's sales team.

*Whether a discount is possible.* Please don't budget for one yet. Volume discounts might be available to high-volume users, and Anthropic negotiates them case by case. Academic and research discounts might also be available. An enterprise arrangement can cover custom rate limits, volume discounts, dedicated support and custom terms. To open that discussion, we email sales@anthropic.com or contact sales from the Claude Console.

*When the bill comes from someone else.* Engineering is evaluating Claude Managed Agents, a product whose sessions are billed for tokens plus session runtime. Among partner-operated cloud platforms, Amazon Bedrock is the only one where it is available. If we run it on Bedrock, AWS bills the sessions, and Anthropic's published Managed Agents rates do not apply, so those costs would belong in the AWS forecast and need AWS's numbers.